Nadia closes the books for a company that holds crypto assets, and she wants a file of last quarter's transactions just by asking for it in Claude Code. The `tres-report-create` skill covers this. It belongs to the TRES Finance plugin, a blockchain accounting plugin for Claude Code kept in the anthropics/claude-plugins-community repository.

The skill generates any TRES Finance report end-to-end through the `tres-mcp` MCP server, which sends GraphQL queries to the backend that the skill calls the BFF. It has Claude pick the report, trigger the export, verify that a report row was actually created, poll until the status is `DONE`, and return the presigned download `link`. Nadia receives that link for her file. If she also wants the numbers examined, the skill allows an optional final step of downloading and analyzing the file.